**JSON Schema dialects in the Model Context Protocol: SEP-1613**

The Model Context Protocol (MCP) carries JSON Schema definitions inside some of its messages, for example to describe the input that a tool accepts. JSON Schema has several versions, called dialects, and a schema has to be read under one of them. SEP-1613, written by Ola Hungerford and created on 2025-10-06, settled which dialect MCP assumes. It is a Standards Track proposal with Final status.

When the proposal was written, the MCP specification did not say which JSON Schema version embedded schemas used. Implementations had split between draft-07 and 2020-12. Clients and servers that assumed different versions hit validation failures, SDK ecosystems diverged, and developers were left to pick a version arbitrarily.

The central rule of SEP-1613 is that an embedded schema with no `$schema` field MUST conform to JSON Schema 2020-12. The rule reaches three places:

- `inputSchema` and `outputSchema` in the `tools/list` response
- the elicitation `requestedSchema` field, which the proposal lists under the `prompts/elicit` request
- future MCP features that embed JSON Schema definitions

Four reasons supported 2020-12. The Python SDK, through Pydantic, and the Go SDK preferred or used it. It offered better validation capabilities and composition support. Multiple maintainers and community members favored it over draft-07. It was also the stable version as of 2025.

SEP-1613 is preserved as a historical record of the design as accepted, and it does not reflect later protocol changes. The current MCP specification and its changelog hold the authoritative requirements.